**A Config page value that reaches every user's desktop**

Administrators adding a connector in Claude for Government should expect one of the values they type to arrive on members' machines rather than remain only on the Config page. Each user's desktop receives the connector's bearer header. If an administrator adds a connector and supplies a bearer header for it, that header goes out to the desktops where Claude Desktop makes the connector's calls.